# Local state and published page in project-artifact, compared

The project-artifact plugin for Claude Code, from Anthropic's claude-plugins-official repository, maintains a project status page in two forms. One is stored locally and the other is published as an artifact.

| | Local state | Published artifact |
|---|---|---|
| Location | The plugin's data directory on the user's machine | A URL minted by the server |
| What it is | The project's config and the latest render | The shareable copy of the page |
| Headless `claude -p` runs | Can build and update pages | Cannot publish, because they lack the Artifact tool |

## How a refresh connects the two

In any later session, the user can say "refresh the artifact". The plugin remembers which sources the project draws on and where the page was published. It gathers live state again, redeploys the page to the same URL and answers with a short summary of what changed.

The stable address depends on a record made early. Since the server assigns artifact URLs, the plugin saves the URL after the first publish and reuses it for each refresh. A link that was bookmarked or added to a team's hub, as the plugin's README recommends, therefore keeps pointing at the refreshed page.

## Where automation stops

`Artifact` is the Claude Code tool that performs publication, and headless runs do not have it. An automated job can prepare or update the page, while the publish step itself happens in an interactive session.